**Q: My Claude API calls keep returning a 503 about the encryption key, even after several retries. What now?**

That is `cmek_key_unreachable`, which means Anthropic couldn't reach the workspace's customer-managed encryption key (CMEK). Its message begins:

```text
The workspace's customer-managed encryption key could not be reached. Try again shortly.
```

Retrying was the right first move, since that is the normal handling for this 503. When the error continues past your retries, you have two next steps. Confirm that the key is available in your key management service, or contact Anthropic support. This error differs from the 400 `cmek_key_network_blocked`, which reports that network access controls blocked the request.